Color-coding SQL in a playground's live preview can be done by wrapping each token type in a `<span>` with its own color class: `kw` for keywords, `tbl` for table names, `str` for quoted strings. Three regex replacements are chained on the `sql` string, and the output becomes the `innerHTML` of the element with id `preview`:

```javascript
const el = document.getElementById('preview');
el.innerHTML = sql
  .replace(/\b(SELECT|FROM|WHERE|JOIN|ON|GROUP BY|ORDER BY|LIMIT)\b/g, '<span class="kw">$1</span>')
  .replace(/\b(users|orders|products)\b/g, '<span class="tbl">$1</span>')
  .replace(/'[^']*'/g, '<span class="str">$&</span>');
```

These lines come from the body of `renderPreview()`, the sample function in the data-explorer template of the Playground plugin for Claude Code.